**I assume etoro needed a big team to build the platform its internal agents run on. Right?**

Not according to Anthropic's case study. One etoro engineer, pair-programming with Claude, took the platform behind the company's internal agents from the first line of code to company-wide production in ten weeks. At peak, that engineer shipped ten releases in nineteen days. The case study says the same work would have taken years before Claude, and it presents the platform as an example of the change in what a small team at etoro, the social trading and investing company, can build.